**How narrow is an agent proxy rule, and does it add a credential?**

Gauging the reach of a newly created Claude Code agent proxy rule involves a few checks on its `ccr_agent_proxy_rule_created` entry in the Compliance API feed (`GET /v1/compliance/activities`). A rule covering all request paths reports 0 in `path_pattern_count`, which otherwise counts its path prefixes or regular expressions. Extra narrowing by a custom condition expression, on top of hosts, ports, methods and paths, is indicated by `has_condition`. Whether allowed requests receive a managed credential from the rule is indicated by `injects_credential`.